**Q: I've always been strict about validation, so my MCP server rejects a retried `tools/call` whenever the client's answers include fields I never asked for. That's the correct behavior, right?**

No, the recommendation goes the other way. In the Model Context Protocol's Multi Round-Trip Requests (MRTR) pattern (specification version 2026-07-28), the client returns the input your server requested in an `InputResponses` object. If that object contains additional, unexpected parameters, the server SHOULD ignore any information it does not recognize or need. Take the values you require and carry on with the call. Validation still has a place: the server SHOULD confirm that the data is a valid `InputResponses` object and that its contents parse correctly. Extra parameters alone are not a reason to fail the request.